**What to show when the request comes back with an error flag**

Jonas is testing a recipe-scaling MCP App in Claude for a bakery chain. His button always prints "Done!" whatever comes back, and a tester notices that sometimes nothing happens in the conversation afterward.

The view, one rendered instance of the app's UI, needs to check the result of `app.sendMessage`. When the result has `isError: true`, the view should treat the message as not accepted. A malformed request can fail in either of two ways: the promise rejects, or the result has `isError: true`. Jonas's TypeScript handles both, using his connected `App` from `@modelcontextprotocol/ext-apps`:

```ts
let message = "Continue in the conversation.";
try {
  const { isError } = await app.sendMessage({
    role: "user",
    content: [{ type: "text", text: "Scale this recipe to 40 loaves: 500 g flour, 350 g water, 10 g salt." }]
  });
  if (isError) {
    message = "Claude didn't take the request.";
  }
} catch {
  message = "The request couldn't be confirmed.";
}
```

He leaves the button usable so that the baker can try again.